Before wiring anything into a geology field school's app, its developer wants one file that proves pictures of rock samples can be described: one saved on the laptop, one hosted online.

Vision in the Claude API handles both in a single request. With the C# SDK, the program imports `Anthropic` and `Anthropic.Models.Messages`, creates an `AnthropicClient`, and awaits `client.Messages.Create`. One `UserMessageParam` lists the `ImageBlockParam` entries first and then a `TextBlockParam` with the question. This complete `Program.cs` uses `claude-opus-5-6` with `MaxTokens = 1024` and prints the text blocks of the reply.

```csharp
using System;
using System.Collections.Generic;
using System.IO;
using System.Linq;
using Anthropic;
using Anthropic.Models.Messages;

AnthropicClient client = new();
string data = Convert.ToBase64String(File.ReadAllBytes("sample.png"));

var response = await client.Messages.Create(new MessageCreateParams
{
    Model = "claude-opus-5-6",
    MaxTokens = 1024,
    Messages =
    [
        new UserMessageParam
        {
            Content = new List<ContentBlockParam>
            {
                new ImageBlockParam { Source = new Base64ImageSource { Data = data, MediaType = MediaType.ImagePng } },
                new ImageBlockParam { Source = new UrlImageSource { Url = "https://example.com/outcrop.jpg" } },
                new TextBlockParam { Text = "What is in these images?" },
            },
        },
    ],
});

foreach (var text in response.Content.Select(b => b.Value).OfType<TextBlock>())
{
    Console.WriteLine(text.Text);
}
```